**The up-to-5-second hold on parallel agents in Claude Code**

A default delay of up to 5 seconds can apply to every agent but the first when Claude Code launches several agents that share a request prefix. The wait is deliberate: the first agent caches the shared prefix, and the held agents can then read it from the prompt cache on their first requests. Claude Code does this in a workflow fan-out of same-prefix agents.